A typical LLM gateway serving Claude Desktop on 3P sees only a short list of experimental traffic. It can receive the MCP tool search headers and fields, the provider's Auto mode review, and the per-turn control and thinking values in `anthropic-beta`, which apply to newer models such as Claude Sonnet 5.5. The list is short because, on most gateway deployments, Claude Desktop switches off the rest of the experimental beta features in Claude Code, which runs the sessions.